Quoting a price per job is hard for a developer who sells trophy-engraving order entry to small shops. The agent clicks through a desktop app, runs a few shell commands and edits a text file, and the developer has been guessing the cost from prompt length.

Claude's computer use tool, which handles the screenshots and clicks, falls under standard tool use pricing, and several items add up. Each screenshot or zoom image sent back in a tool result is billed as image input. Tool execution results returned to Claude consume tokens as well. The bash tool and the text editor tool, when included beside computer use, bring token costs of their own.

Guessing is unnecessary. The `usage` field of a response gives the exact count for that request, and the token counting endpoint provides an estimate before sending. The developer sums `usage` across sample jobs to set the quote.